The session's `resources` array carries the GitHub repo, its token and its branch in the code-review setup for Claude Managed Agents (beta `managed-agents-2026-04-01`). It belongs to the `POST /v1/sessions` body:

```json
"resources": [
  {
    "type": "github_repository",
    "url": "https://github.com/owner/repo",
    "mount_path": "/workspace/repo",
    "authorization_token": "ghp_...",
    "checkout": { "type": "branch", "name": "feature-branch" }
  }
]
```

None of this appears in the earlier `POST /v1/agents` call, whose body for the reviewer consists of `name`, `model`, `system` and `tools`.